**Where are the prompt and the reply in a Safety Case message read?**

I'm new to this API. My parser also crashed on one item because the reply was empty.

**Answer:** Both live in `details.content` of the object that the Safety Cases API (beta, part of the Compliance API) returns for a flagged message. The `request` field has the stored request and `response` has the stored response. Here is a shortened example of type `create_message`:

```json
"content": {
  "type": "create_message",
  "request": {
    "model": "claude-opus-5-6",
    "max_tokens": 1024,
    "messages": [{ "role": "user", "content": "Hello, Claude" }]
  },
  "response": null
}
```

A `null` in `response`, as shown, means that no response was stored for that message. Make your parser handle that case.